Dele analyzes service data for a hotel group. Ahead of a planning meeting, his director asks two things: whether the phone line still deserves investment, and why guest ratings of support look the same year after year.

Both questions match a topic in the Anthropic and Vapi webinar "Voice and Intelligence: Building the Human Interface for Customer Experience." Its page lists, among the things viewers will learn, "Why voice is the highest-intent channel, and why CSAT hasn't moved in a decade." CSAT is short for customer satisfaction.

The two statements, that voice ranks highest in intent and that CSAT has been flat for a decade, are the webinar page's claims, so Dele should attribute them that way in his notes. For the reasons behind them, he can watch Nikhil Gupta of Vapi and Marius Buleandra of Anthropic on demand on claude.com.